Staff at a botanical garden fill in a spreadsheet of partner systems, and a script turns each row into a login for Claude. Some label cells are empty, some hold line breaks, and one contains a pasted string starting with `sk-ant-`.

The script calls the Claude Tag API, a beta available only to Claude Enterprise organizations, and each label becomes the `display_name` of a Bundle credential. That string is required and must satisfy three rules: it stays on one line, it is not blank, and it does not contain `sk-ant-`. All three kinds of problem cell break a rule. A refused field means the API stores nothing for that request, so the script should check each label first and report bad rows. A label like `"display_name": "Seed supplier catalog"` passes.